**Q: How should I design my JSON schema when Claude's tools can still be working in the background?**

Plan for interim answers. With structured outputs and async tools on the Claude Messages API, Claude can end its turn while a tool call is still running. A JSON response is therefore not always the final answer.

You have two ways to tell the difference. One is in the schema: add a field that says whether the work has finished, for example a boolean that you name yourself, and read it before acting on the response. The other is in your application: check your own running calls before you treat the response as final. If a price lookup that you started is still running when the JSON arrives, hold off on treating that JSON as the finished quote.